**Why `>=0.27` is the wrong lower bound for the SDK's HTTP library**

A lower bound like `>=0.27` comes from the numbering of `httpx`. The fork that version 1.x of the Claude API's Python SDK, `anthropic`, is built on counts its releases separately and starts at 2.0, so the old specifier must not be copied onto it.

```text
wrong:  httpx2>=0.27
right:  httpx2>=2.0
```

Projects can also follow whatever `anthropic` resolved, with `pip index versions httpx2` as the check. Either way, the pin is chosen from the version line of `httpx2`.